Effort, Claude Platform's control for token spending, shapes tool use along with prose. It applies to tool calls and their function arguments in the same way that it applies to text responses and explanations. At a lower level, Claude issues fewer tool calls and writes the ones it does make more tersely. A developer who reduces effort for a tool-using agent should expect that change in addition to the effect on written text.